**Q: I read Anthropic's May 19, 2026 announcement for Claude Managed Agents and assumed dreaming, outcomes, and multiagent orchestration all shipped in public beta together. Is that right?**

A: Not quite, because dreaming was at a different release stage. As of May 19, 2026, dreaming was in research preview in Managed Agents on the Claude Platform, and developers had to request access to use it. Dreaming is the scheduled process that reviews agent sessions and memory stores and curates memories. Outcomes, multiagent orchestration, and memory were the features in public beta as part of Managed Agents on that date.